**Interrupting a run started with `query()`**

*Python Agent SDK. Need to interrupt Claude mid-task. Can `query()` do it? Also, do I need the client class for hooks?*

Interrupts aren't available through `query()`. In the Python Agent SDK, which offers the `query()` function and the `ClaudeSDKClient` class for interacting with Claude Code, only `ClaudeSDKClient` supports them, so switch to the class if your program has to interrupt Claude.

Hooks are a different story, because both interfaces support them. The same goes for streaming input and custom tools: they work with `query()` and with `ClaudeSDKClient`. Among those four features, interrupts are the only one that forces the choice of `ClaudeSDKClient`.